**When a session's own name is missing from the listing**

With Remote Control connected, a Claude Code session may omit the top line of `/list-agents`, the line that gives its own name. The line stays only if you entered the name yourself at this terminal after the most recent launch or resume, either through the `--name` flag or by typing it after the rename command. To get a name displayed, go to that session's own keyboard, choose one not already in use, and enter it after `/rename`.